# Worked example: what a Claude Code 0.2.34 installation could do

**Problem.** A developer in April 2025 ran `claude --version` and saw 0.2.34. She had five wishes for Claude Code, three of them about MCP servers (programs that implement the open MCP standard). Which wishes did her build already meet? Every version compared here is dated April 2, 2025, so the date can't settle the question and the version number has to.

**1. A color theme with better terminal compatibility.** The ANSI color theme was added in 0.2.30. Her build was newer, so she had it.

**2. Step-by-step help with adding an MCP server.** Version 0.2.32 introduced the interactive setup wizard, started with `claude mcp add`. She had this too. It was not a lasting choice, however: version 0.2.108 (May 13, 2025) deprecated the wizard interface in favor of other MCP commands.

**3. Importing the MCP servers she had in Claude Desktop.** The command `claude mcp add-from-claude-desktop` first appeared in 0.2.36, after her version.

**4. Adding or removing several configuration values in one command.** It was 0.2.37 that let `claude config add` and `claude config remove` take multiple values, with commas or spaces as separators. Her build predated that.

**5. An app launch that didn't wait for MCP servers.** MCP server startup stopped blocking the app from starting up in 0.2.41, the latest of the versions in question.

**Answer.** Version 0.2.34 met wishes 1 and 2. Wish 3 needed 0.2.36, wish 4 needed 0.2.37, and wish 5 needed 0.2.41, which was therefore the lowest version to cover all five.